A credit analyst inherits a workbook and needs to tell quickly which cells were typed in, which are calculated and which pull from another tab. In a data pack built with the datapack-builder skill in Anthropic's Investment Banking plugin, the color of the text answers that.

The skill makes the font colors of the xlsx skill, which it uses for Excel work, mandatory:

- **Blue text (RGB 0,0,255)** marks all hardcoded inputs, such as historical data and assumptions. It is not used for normal text.
- **Black text (RGB 0,0,0)** marks all formulas and calculations.
- **Green text (RGB 0,128,0)** marks links to other sheets.

A historical revenue figure entered from a filing is therefore blue, a margin computed from it is black, and a cell that links to it from another sheet is green.